**Upgrading a model so that a long draft can pause mid-text**

A team on a model that predates Claude Opus 4.8 enables resumption on the Claude API, and the request goes through. For that model, though, the only pause points come directly after a server tool call or result. Moving to Claude Opus 4.8, or to a Claude 5 or later model, gives the team a supported model. On a cloud platform the list might be smaller. The feature in question is Resumable Messages, in beta under the header `resumption-2026-10-08`.